**Q: I haven't set up an API key yet. Am I right that I can still click around the ACME Mobile demo in commerce-agents without one?**

A: Yes, that's right for everything except chat. In the telecom example of Anthropic's anthropics/commerce-agents repository, browsing the catalog works without a key, and so do the widgets on the merchant portal. Chatting with either agent is the part that needs `ANTHROPIC_API_KEY`. You can supply that variable in one of two places: the `.env` file at the root of the repository, or the environment. Until it is set in one of them, you can look through the ACME Mobile catalog and the portal's widgets, but the chat prompts won't be usable.